**Store the reminder text instead of recomputing it**

Many agent harnesses rebuild the request from live state, so a note such as "Tokens used so far: 41,200" comes out different on each call. On the Claude Messages API, that pattern breaks history once the note has been sent as a one-turn system message. Save the exact message and replay it, even after the model stops receiving it. With models that have preserved thinking, a dropped, retimed or rewritten copy makes later thinking blocks fail the prefix check, which can produce a 400. The rule covers turn-scoped system messages, the beta feature set with `clear_at: "next_user_message"` under the header `mid-conversation-system-clear-at-2026-08-21`.